**Why `"25.00"` fails as a budget amount**

Writing a cap in dollars and cents, as in `"25.00"`, gets a 400 from Claude Managed Agents, because the platform expects whole cents; $25 is written `"2500"`. The same status comes back for an amount of zero, a negative amount, or a currency other than `USD`. A corrected value looks like this:

```json
{"amount": "2500", "currency": "USD"}
```

Both fields belong to `max_list_cost` in the beta session `budget` object.